The maintainer of a Spring-based ticketing server hears from several colleagues that Claude Code won't connect to it. Each of them sees a message that the server "rejected Claude Code's elicitation capability". She owns the code and would like to fix it on the server side.

Upgrading the dependency is that fix. MCP (Model Context Protocol) servers built on Java MCP SDK 0.11.0 through 0.17.0 can't parse the `form` and `url` elicitation modes that Claude Code declares in its handshake, so they refuse the connection. She can move the server to Java MCP SDK 0.17.1 or later, or, since it uses Spring AI, to Spring AI 1.0.7+ or 1.1.6+. Colleagues who had worked around the error with `"bareElicitationCapability": true` in their Claude Code MCP configuration should remove that field once the upgraded server is in place.